Nothing changed in the code of Fatima's event-ticketing platform, yet every Zoom credential it held for one organizer stopped working overnight. She wants to know why and how the platform should react next time.

The Zoom plugin's OAuth token lifecycle guide, in Anthropic's knowledge-work-plugins repository, covers this symptom: all tokens revoked unexpectedly. The cause it gives is that the user re-authorized the app or removed it. Re-authorizing invalidates all previous tokens for that user and issues new ones. Removing the app invalidates all of that user's tokens, and the user must re-authorize to grant access again.

The guide's solution has two parts. The app should detect 401 errors (Unauthorized, for an expired or invalid access token) and 4741 errors ("Token has been revoked"), and it should then prompt the user to re-authorize.